**I like the security-guidance plugin's checks on commits, but the review after every single reply is more than I want. Do I have to uninstall the whole thing?**

You don't. Each layer of this Claude Code plugin has its own environment variable, and turning one off leaves the others running:

| Variable | What it turns off |
| :- | :- |
| `ENABLE_PATTERN_RULES=0` | The per-edit pattern check, a string match on edits |
| `ENABLE_STOP_REVIEW=0` | The end-of-turn diff review |
| `ENABLE_COMMIT_REVIEW=0` | The commit and push review |

The review after each reply is the end-of-turn diff review, so set `ENABLE_STOP_REVIEW=0`. The pattern check keeps running on edits, and commits or pushes that Claude makes through its Bash tool still get reviewed.